# How to hide older model versions in the Claude Code `/model` picker

On Amazon Bedrock and Google Cloud's Agent Platform, pinning a model with an `ANTHROPIC_DEFAULT_*_MODEL` variable does not remove older versions from Claude Code's `/model` picker. Pin `us.anthropic.claude-opus-4-8` on Bedrock, and users on v2.1.345 or later can still choose **Opus 4.7** or **Opus 4.6 (1M context)**. Some of the older rows can be versions you never enabled with your provider. Newer versions are already hidden by default, unless the session is using that version or started on it.

**1. Add `modelPicker` to managed settings.** Set its `replaceBuiltInOptions` field to `true`.

**2. List the rows to show in `options`.** Name each pinned model by its alias, such as `opus`, and name any other model by your provider's model ID. This configuration fits a deployment that pins Fable, Opus, Sonnet, and Haiku:

```json
{
  "modelPicker": {
    "replaceBuiltInOptions": true,
    "options": [
      { "model": "fable" },
      { "model": "opus" },
      { "model": "sonnet" },
      { "model": "haiku" }
    ]
  }
}
```

**3. Add fallback versions.** To keep automatic model fallback working, include your provider's IDs for the fallback versions. For example, add versions 4.8, 5, and 5.5 when Opus isn't pinned, and versions 5 and 5.5 when Sonnet isn't pinned.

**4. Check the result.** Start a new session and run `/model`. Expect the **Default** row, rows from your list such as **opus**, and any other model the session is using.

Hiding a row does not block the model. A user who knows the ID can still select it, for example with the `--model` flag. Blocking requires restricting model selection instead.